Anthropic's Guidelines for Organizations Serving Minors give four examples of safety measures for products that incorporate Anthropic's API(s) and are used directly by minors: age verification systems, content moderation and filtering, monitoring and reporting mechanisms, and educational resources and guidance for minors. The list is not exhaustive. An organization's measures may include these four but are not limited to them, and they should be tailored to the organization's use case.